**If I pass only `{"type": "clear_tool_uses_20250919"}` to the Claude API and nothing else, what behavior am I signing up for?**

You get tool result clearing, a context editing strategy in beta (header `context-management-2025-06-27`), with all five options at their defaults:

* `trigger`: clearing activates after the prompt exceeds 100,000 input tokens.
* `keep`: the 3 most recent tool use/result pairs stay.
* `clear_at_least`: none, so no minimum amount has to be cleared.
* `exclude_tools`: none, so no tool is protected by name.
* `clear_tool_inputs`: `false`, so the parameters of Claude's tool calls remain and only the results are removed.

One exception applies under the defaults and under any other settings: a tool call that you answered with `status: "running"` is never cleared, and neither are its results.